An event in an organization normally shows up in Compliance API query results no more than 1 minute after it happens, and it stays retained for 6 years. A client should allow extra time in two cases, namely Security posture activities and some `ccr_session_deleted` activities, since both can exceed the one-minute window. These timings describe Anthropic's Activity Feed, the endpoint at `/v1/compliance/activities`.